A **setup token** that you got for the correct Claude Enterprise MCP tunnel is revoked during the cleanup after a domain or ID correction. An Owner does this under **Setup tokens** on that tunnel's page in claude.ai, for each such token. The requirement doesn't depend on a second tunnel: it holds even when no other tunnel was involved at all. The one exception is a token that is already revoked, which needs nothing further.